"Can we pour concrete Thursday, and is the pump truck free?" A site foreman's question needs a forecast from one hosted tool server and a booking from another. The construction app currently makes two Claude calls and glues the answers together.

One call is enough. The MCP connector (beta) can connect a single Messages API request to multiple remote Model Context Protocol (MCP) servers. Each server gets its own entry in `mcp_servers` with a unique `name`, and exactly one `mcp_toolset` in `tools` references each name. In the Python SDK:

```python
client = anthropic.Anthropic()

response = client.beta.messages.create(
    model="claude-opus-5-6",
    max_tokens=1000,
    messages=[{"role": "user", "content": "Can we pour concrete Thursday, and is the pump truck free?"}],
    mcp_servers=[
        {"type": "url", "url": "https://forecast.example.com/sse", "name": "forecast"},
        {"type": "url", "url": "https://equipment.example.com/sse", "name": "equipment"},
    ],
    tools=[
        {"type": "mcp_toolset", "mcp_server_name": "forecast"},
        {"type": "mcp_toolset", "mcp_server_name": "equipment"},
    ],
    betas=["mcp-client-2025-11-20"],
)
```

Both servers must be publicly exposed through HTTP.